**Q: Our internal model gateway refuses streaming requests. Does that rule out upgrading self-hosted Claude Managed Agents from 0.16.0, or is there a switch somewhere?**

There's a switch. A model gateway sits between your server and the inference provider, and if yours is an `anthropic-messages` gateway that rejects streaming, model calls from the new release can fail after an upgrade from 0.16.0 or earlier. Set `inference.gateway.streaming` to `false` to handle this.

Make the edit in the new release's files, doing the preparation while the old release is still running. It's worth finding out at the same time whether the gateway rejects web tools. That is a separate cause of failed model calls in self-hosted Claude Managed Agents, and its fix is to delete every `web_tools` setting.